Sorting a week of bad answers from his company's document bot, support-operations engineer Kofi finds three piles. Some retrieved fragments make no sense outside their document. Some searches for an exact term miss it. In others, relevant and irrelevant passages are poorly ordered.

Each pile matches a technique in the Claude Cookbook guide "Enhancing RAG with contextual retrieval" (September 13, 2024):

- **Contextual embeddings** add context to each chunk before embedding and solve the "isolated chunk" problem.
- **Hybrid search with BM25** pairs keyword search with semantic search and catches keyword-specific queries that embeddings miss.
- **Reranking** applies more sophisticated relevance scoring to a larger candidate set to refine the final selection; the guide uses Cohere's `rerank-english-v3.0`.

Kofi can pick by his largest pile, bearing in mind that hybrid search requires Elasticsearch infrastructure and that reranking adds latency and per-query API costs.